A document controller at a valve plant keeps bouncing engineering write-ups that arrive in unfamiliar layouts. He asks what format to expect from design-choice memos drafted with Claude.

The trade-study-report skill in the Claude for Manufacturing plugin writes its decision memo in the plant's own memo template, where one was captured at `onboarding`, the plugin's setup skill. The reason it gives is that a trade study goes into the design record and gets defended in a review, so it has to arrive in the shape that record expects.

Without that template, Claude falls back in order: first to prior trade studies for format, then to a neutral structure. It also names which of these it used, so that nobody at the plant mistakes a fallback format for their own.